**Rebuilding a saved conversation as a prefix check cause**

Rebuilding a saved conversation is among the causes of prefix check failures in the Claude API. The prefix check runs on requests that return thinking blocks to models with preserved thinking, and it fails when `system`, `tools`, or an earlier message changed after Claude produced a block. This cause has a fix of its own, separate from the fixes for a changing system prompt, a changing tool list, or trimmed history.